# How the Claude API pairs HTTP status codes with error types

Every failed request to the Claude API returns an HTTP status code and a named error type. The pairing is predictable, so one table covers the standard cases.

| Status | Error type |
| --- | --- |
| 400 | `invalid_request_error` |
| 401 | `authentication_error` |
| 402 | `billing_error` |
| 403 | `permission_error` |
| 404 | `not_found_error` |
| 409 | `conflict_error` |
| 413 | `request_too_large` |
| 429 | `rate_limit_error` |
| 500 | `api_error` |
| 504 | `timeout_error` |
| 529 | `overloaded_error` |

A 400 with `invalid_request_error` reports a problem in the format or content of what you sent. That type is also a catch-all: the API might attach it to a 4XX status that is absent from the table. Code that branches on the type should therefore not assume that `invalid_request_error` always arrives with status 400.

Two other client errors point at narrower faults. A 404 `not_found_error` says that the requested resource could not be found, so inspect the endpoint path and every resource ID in the URL. A 413 `request_too_large` says that the request has more bytes than allowed, and each endpoint has its own maximum.

The pairing also loosens on the server side. Status 504 means that processing timed out, but `timeout_error` can accompany other statuses. One example is a 500 returned when the server's time limit is reached before the response begins. A 500 is thus worth reading twice: check whether its type is `api_error` or `timeout_error`. For Messages API requests that run long, switch to the streaming Messages API.